**The console on a self-hosted Claude Managed Agents server**

The console is a part of a self-hosted Claude Managed Agents server: the server has its own console, and you set up sign-in for it. Risk detection uses this console too. Risk detection is the feature in which Claude reviews agents' sessions daily for risky behavior, such as data exfiltration or credential misuse. To start a risk detection check immediately, click **Run check** in the console on your server. Some servers can't run risk detection, so confirm that yours can before you count on running checks there.